**When a background summary request returns no block**

A Claude Messages API conversation keeps its full history when a summary request comes back without a compaction block, the block that would replace the summarized messages. That request is finished, so the application is free to send another. In the Python SDK code below, `pending` is the future for the request and `sent` counts the messages it held:

```python
if pending is not None and pending.done():
    summary = pending.result()
    if summary.stop_reason == "compaction":
        history[:sent] = [{"role": "assistant", "content": summary.content}]
    pending = None
```

This test of `stop_reason` carries over unchanged from the regular compaction loop to background compaction (beta header `compact-2026-09-04`).